**Ultraplan in Claude Code**

Ultraplan was a Claude Code feature that was removed in version 2.1.222, released on August 4, 2026. Instructions that refer to ultraplan describe Claude Code as it was before that release. To see which version is installed, and so whether it comes before or after the removal, run:

```
claude --version
```